**Q: How do I filter PagerDuty incidents through the API? And can I just get a count?**

Use `GET /incidents` for the list. The pagerduty-api reference in Anthropic's claude-tag-plugins repository gives these filters: `statuses[]` (`triggered`, `acknowledged`, `resolved`), `service_ids[]`, `team_ids[]`, `user_ids[]` (users currently assigned), `urgencies[]` (`high` or `low`), `since`/`until` in ISO-8601, `date_range=all` and `incident_key`. To order results, set `sort_by` to `created_at`, `resolved_at` or `urgency`, followed by `:asc` or `:desc`. The endpoint also accepts `include[]` (values such as `assignees` or `services`), `limit` and `offset`.

```
GET /incidents?statuses[]=triggered&urgencies[]=high&sort_by=created_at:desc
```

For a number only, `GET /incidents/count` counts the matching incidents and takes the same filters as the list.